**A 10-minute limit on stalled subagents**

Ten minutes is how long a subagent can stay stalled mid-stream before Claude Code ends it with a clear error rather than leaving it hanging in silence. The same release let users press Esc to cancel wakeups that `/loop` has pending, and labelled those wakeups "Claude resuming /loop wakeup". Both changes belong to version 2.1.113.